**Q: To add a column to an existing BigQuery table over REST, I have to delete the table and recreate it with the new schema, don't I?**

No, a partial update is enough. Send a `PATCH` request to the table, where `{p}`, `{d}` and `{t}` are the project, dataset and table:

```
PATCH /projects/{p}/datasets/{d}/tables/{t}
```

In the request, supply a superset schema, meaning the columns the table already has plus the new ones. Adding columns this way is the example that the bigquery plugin's API reference (in the GitHub repository `anthropics/claude-tag-plugins`) gives for the table `PATCH` endpoint. `PUT` on the same path is a full replace rather than a partial update. Avoiding the delete matters too, because the same reference warns that a table `DELETE` is irreversible.